Not running is the default when a Claude Managed Agents (beta) client receives a custom tool call with a permission it doesn't recognize. Just two values lead to execution: `allow`, and `ask` once someone approves and the decision has been sent. The approver sees the call's `name` and `input`, which the tool then receives. In this Python sketch, `approved_by_user` is your function and `event` is an `agent.custom_tool_use` event. The field being tested is `evaluated_permission`.

```python
def should_run(event) -> bool:
    if event.evaluated_permission == "allow":
        return True
    if event.evaluated_permission == "ask":
        return approved_by_user(event.name, event.input)
    return False
```